Six plans include the ability to design inside Claude, according to Anthropic's changelog entry dated December 14, 2026. The Free plan is among them, along with Pro, Max, Ultra, Team, and Enterprise. What these plans give access to is the design product that Anthropic built into Claude and that previously had its own site, named Claude Design.